Which platforms let a developer filter Claude's web search and web fetch domains through both the Messages API and Managed Agents? Three do, and the choice of model does not narrow this, since all models are covered in each API. The status depends on the API: Beta for Managed Agents, Available for the Messages API. The platforms offering web domain restrictions (`allowed_domains` and `blocked_domains`) this way are Claude Models on Google Cloud (Anthropic managed), Claude Platform on AWS, and the Claude API.